**Q: My cURL request to Claude's Messages API works. How do I write the same thing with the TypeScript SDK?**

The JSON body becomes the object you pass to `client.messages.create`, with the same three field names: `model`, `max_tokens` and `messages`. Await the call and keep the result in a constant.

```typescript
import Anthropic from "@anthropic-ai/sdk";

const client = new Anthropic();

const message = await client.messages.create({
  model: "claude-opus-5-6",
  max_tokens: 1000,
  messages: [{ role: "user", content: "Explain what a leap second is." }]
});

for (const block of message.content) {
  if (block.type === "text") {
    console.log(block.text);
  }
}
```

The second half replaces reading the JSON by eye. Following the Claude API quickstart, it walks `message.content`, keeps each block where `block.type === "text"`, and sends `block.text` to `console.log`. The terminal then shows Claude's answer as text.